Before retiring an old access token kept in a vault, Olu, an administrator at a game studio, had planned to copy its secret value out of the reply as a last backup. He asks a colleague whether that will work.

It will not. The Claude API's beta Archive a Credential endpoint, `POST /v1/vaults/{vault_id}/credentials/{credential_id}/archive`, returns a `BetaManagedAgentsCredential` object. That object represents a credential stored in a vault, and sensitive fields are never returned in responses. The reply describes the credential without handing back the secret.

What Olu can read from the reply is descriptive data. The example 200 response includes fields such as `id`, `vault_id`, `display_name` and `metadata`. His script can record those to note which entry it archived, and he drops the backup step that relied on the reply.